**Scope of Anthropic's BAA**

Anthropic's Business Associate Agreement (BAA) applies to one organization only: the one that accepted it. It also leaves certain features out. Examples of exclusions are Claude Console, Cowork in the cloud, and features currently in beta such as Claude in Office, Claude Design, Claude Slides, and Claude Docs. These are examples rather than a complete list of what falls outside the agreement.